Information hidden deep inside long documents, or spread over many files, is the retrieval problem that Anthropic addressed for Claude Enterprise customers on April 15, 2025. Its approach gives Claude a specialized index of an organization's documents, intended to raise the quality and accuracy of what Claude retrieves. The index is used once an Enterprise plan administrator switches on the organization-wide option named Google Docs cataloging.